**Q: We run Claude Code on Amazon Bedrock. I assumed the byte-level idle watchdog covers Bedrock automatically, the way it does on the direct Anthropic API. Right?**

No. For Amazon Bedrock `vnd.amazon.eventstream` responses, Claude Code leaves the byte-level streaming idle watchdog off by default. That watchdog closes a stalled streaming connection, and on Bedrock you opt in by setting `CLAUDE_ENABLE_BYTE_WATCHDOG_BEDROCK` to `1`:

```bash
export CLAUDE_ENABLE_BYTE_WATCHDOG_BEDROCK=1
claude
```

Opting in has a second effect: Bedrock streaming requests also become subject to the first-byte deadline, which limits how long Claude Code waits for the first byte of a response. To change the watchdog's timeout, set `CLAUDE_STREAM_IDLE_TIMEOUT_MS`, a value in milliseconds. If `CLAUDE_BYTE_STREAM_IDLE_TIMEOUT_MS` is set as well, that one wins for the byte-level watchdog.